**A reviewer flagged my pull request because I wrote my own class that stitches Claude's stream deltas back into a response object. It's Java. Is there really something built in for that?**

Your reviewer has a point. The Anthropic Java SDK includes `MessageAccumulator` (`com.anthropic.helpers.MessageAccumulator`), a helper that takes the streaming events and builds the final message from them. That message covers the content, the tool calls, the stop reason and the usage, so you shouldn't join the deltas (the incremental pieces of the response) by hand.

```java
MessageAccumulator accumulator = MessageAccumulator.create();
try (StreamResponse<RawMessageStreamEvent> streamResponse = client.messages().createStreaming(params)) {
    streamResponse.stream().forEach(accumulator::accumulate);
}
Message message = accumulator.message();
```

Two conditions apply. `accumulator.message()` throws unless the stream was read to its end, and streams from `client.beta().messages()` need `BetaMessageAccumulator` instead.